When Anthropic wants to give people an early look at an idea it is still exploring for Claude, the version they try may differ considerably from whatever becomes generally available later. Significant change is more likely at this stage than at the beta stage, since development has not progressed as far. A Claude feature in this position carries the label "research preview."